A landscaping firm's office manager is about to start contacting people from a new prospect list. Some of the addresses were worked out from how colleagues at the same company write theirs, and he needs to know which ones those are.

For this case, the lead-finder skill in Anthropic's Small Business plugin tells Claude to mark the address as inferred and not verified, never to present it as fact. Its good example reads:

```
Contact: Dana Whitfield, Facilities Director
Route:   dana.whitfield@ridgelinepg.com
Confidence: inferred — pattern-matched from two other addresses at this
            company, not verified
```

The label has a job to do. The downstream outreach step treats inferred addresses differently, and it can only do that if the confidence level is honest. The skill also warns that sending to guessed addresses at volume gets the owner's sending domain flagged.